The Claude Academy course "Claude with Amazon Bedrock" contains 8 quizzes. Seven are tied to a topic: working with the API, prompt evaluations, prompt engineering, tool use, Retrieval Augmented Generation, features of Claude and the Model Context Protocol. The eighth is the final assessment quiz, which closes the course outline. The course also has a completion badge.